**Q: In my Claude Code mod, the `cache: true` block is in `prompt`, but I also pass a `system` string. Does `system` need its own breakpoint? And is it fine to tweak `system` on each call?**

It needs no separate breakpoint, and tweaking it will cost you the cache. The Claude API caches the prefix, meaning the start of the request up to your breakpoint. In a `$.model.complete` request, `system` comes before `prompt` in that prefix, so a breakpoint in `prompt` covers `system` too.

The same ordering has a downside: a call with a different `system` misses the cache, even when the cached block in `prompt` is unchanged. Keep `system` identical across calls that should share a cache entry, and put whatever varies in a `prompt` block after the breakpoint.